**What goes in `aks.networkPolicy`, true or false? Installing self-hosted Claude Managed Agents on AKS.**

Neither, because it takes a name. Enter your cluster's network policy engine, which is `cilium`, `calico`, or `azure`.

That engine also determines which values of `egress.mode`, the setting for what sandboxes can reach, are open to you. On Azure Kubernetes Service, the `closed` and `gateway` modes have three requirements: the `cilium` engine, LocalDNS (a DNS proxy on each node) turned off, and extra setup described in the documentation in your release's archive. A cluster running `calico` or `azure` should keep `egress.mode: publicInternet`.